**A loop that blocks until a Message Batch ends**

*Second week with the Anthropic Python SDK! My next pipeline step must start only after my Claude batch completes. What does the waiting code look like, and what do I feed it?*

Poll the Message Batches API: retrieve the batch, stop if `processing_status` equals `"ended"`, and otherwise sleep for 60 seconds and ask again. The input is the batch's `id`, which you get from the response when you create the batch or by listing your batches.

```python
import time

import anthropic

client = anthropic.Anthropic()

MESSAGE_BATCH_ID = "msgbatch_01HkcTjaV5uDC8jWR4ZsDV8d"

while True:
    message_batch = client.messages.batches.retrieve(MESSAGE_BATCH_ID)
    if message_batch.processing_status == "ended":
        break
    time.sleep(60)

print(message_batch)
```

When the loop exits, all requests have finished processing and the results are ready.